**Interview round: threshold compaction, with model answers**

An interviewer hiring for a Claude Messages API integration role might probe threshold compaction, the beta feature that summarizes older context once input tokens reach a threshold.

*"Describe the configuration surface from memory."* A strong candidate names one object inside `context_management.edits`, enabled by the beta header `compact-2026-01-12`. The string `"type": "compact_20260112"` is required. Optional `trigger` is an object governing when compaction fires, optional `instructions` is a string governing how the summary is written, and optional `pause_after_compaction` is a boolean governing whether the API halts after summarizing.

*"What does this Python call do to the built-in prompt?"*

```python
client.beta.messages.create(
    betas=["compact-2026-01-12"],
    model="claude-opus-5-6",
    max_tokens=16000,
    messages=messages,
    context_management={"edits": [{
        "type": "compact_20260112",
        "instructions": "Focus on preserving code snippets, variable names, and technical decisions.",
    }]},
)
```

It discards it. A weak answer says the sentence is appended; in fact `instructions` (`Instructions` in C# and Go) is a full replacement.

*"Product wants to display the summary in the chat window."* The candidate should push back. The text in a `compaction` block may hold confidential values, and this remains possible even under the default prompt of Claude Opus 5.6 and Claude Sonnet 5.6, which tells Claude to omit values that system messages say not to reveal.

*"With pausing on, a response arrives with stop reason `refusal` and an empty `compaction` block. Explain it."* Safeguards blocked the summary, and the API paused anyway. The policy category, when one exists, is in `stop_details` (`stopDetails` for Java and PHP, `StopDetails` for C# and Go). No summary stands in for the history, so the next request has to keep the original messages.